A product that drafts replies on demand and also summarizes old tickets with the Claude API has two kinds of work: a user waits for the drafts, while the summaries could go to batch processing. A code-based cost profile captures that difference as latency tolerance. It also reviews what both jobs produce, noting the length of the visible responses and the configured `max_tokens` value, which make up the output check.